**Q: Every webhook I receive says `"type": "event"`. How am I supposed to tell them apart, and what kinds of things can show up?**

The top-level `type` of a `BetaWebhookEvent` in the Claude API's beta webhooks is always `event`, so look one level down. The `data` field is a union named `BetaWebhookEventData`, meaning that it holds one of many possible object shapes. Each member has its own `type` string, such as `session.updated`, `vault.created` or `deployment_run.failed`. Branch on `data.type` to know which shape you have.

The union covers events for these resources: sessions, vaults, vault credentials, agents, deployments, deployment runs, environments, memory stores, user profiles, external keys and External Storage. Fields differ between members, so check the type before reading resource fields such as `vault_id` or `session_id`.